Eamon, a soil scientist at an agricultural company on an Enterprise plan, has months of work in the Claude Science desktop app and a list of questions about what happens to it now that the app has closed. He had been planning to copy notes over by hand.

One address covers both needs: claude.ai/move-claude-science. Users of the old Claude Science desktop app go there to add their app work to Claude, and also to get answers about moving. Because Eamon's company is on Enterprise, there may be an extra step. On Team and Enterprise plans, an admin may need to allow it first. If Eamon can't add his work yet, he should ask his organization's admin to allow it and then return to claude.ai/move-claude-science.